After uploading a Plugin, a Claude Enterprise administrator can check which skills, commands, agents, hooks, CLIs and MCP servers its served version holds. Skills, commands and agents (`skill`, `command`, `agent`) appear under their own names. A `hook` is named by the event it runs on, a `cli` by its executable, and an `mcp_server` by its manifest key, and these three always have a null `description`. The list is the `components` field, null if not enumerated, on the Plugin object (`type` `plugin`, with an `id`) that the Claude Plugins API's Create Plugin endpoint returns.